**Worked example: first-week requests for an invoice exception agent**

Anthropic's article "Don't let infrastructure slow down your agent build" (December 14, 2026) follows a hypothetical agent that helps a manufacturer's accounts payable team investigate invoice exceptions, which are supplier invoices that don't match the purchase order or goods receipt. The agent calls three MCP servers: purchasing, invoices and supplier master. Applied to this agent, four of the article's week-one requests look like this.

To business unit IT or a central platform infrastructure team, the builders send a request for production data access, meaning read-only access to the workstream's input and output data sources. Approvals and sign-offs can slow the answer.

The owners of the purchasing, invoice and supplier systems receive the request for backend access and capacity. It asks for API access to each live system the agent will call, that system's connection and rate limits, and a replica for load testing with bursts and retries ahead of the first production run. Delay can come from exposing an API or provisioning the replica.

Platform and security teams get two requests. The first is an MCP gateway, a single endpoint for all three systems, with one service identity and route for evals and a separate one for production. Designing authentication and opening a network path to private systems can take time.

The second is an agent runtime, a place to run the invoice agent, usually a sandboxed container. The request also covers the agent harness and the infrastructure that starts and manages runs. Here the potential bottleneck is the security review of the sandbox and of its outbound network access.